**The thinking-token-count beta in the Anthropic Java SDK**

The thinking-token-count beta provides estimated tokens in thinking block deltas, the incremental updates to a thinking block that arrive when a response is streamed. The Anthropic Java SDK added support for it in version 2.34.0, released on 2026-05-21. The figures are estimates, and the feature was added as a beta.